The directory named in a `something already exists at the memory store's path` log line may or may not be safe to delete on a self-hosted Claude Managed Agents (beta) host. First find out whether a worker is still running a session on that path. If so, leave the directory alone, because that worker deletes it after finishing with the session. If no worker is using it, remove it yourself, knowing that any edits inside that had not yet synced to the memory store are lost.